# Choosing an extension for the Sentry autofix quickstart

The Sentry autofix quickstart (`managed-agents/sentry-autofix` in anthropics/claude-quickstarts) turns a new Sentry error into a pull request through one Claude Managed Agents session per issue. Its CLAUDE.md tells Claude to offer extensions only once the base fix loop works, and to ask the user which ones they want. Seven are listed: Outcomes, Seer webhooks, `SessionToolRunner`, an alert for a lapsed grant, a Slack notification, a feature-flag tool, and a schedule instead of webhooks. Four of them match these situations.

**Weak fixes should get another attempt.** Choose Outcomes. Start the session with `user.define_outcome` and a rubric in place of `user.message`, and a grader returns weak fixes for another iteration. The suggested rubric has three checks: the new test fails before the fix, the whole suite passes after it, and the diff touches only what the root cause needs.

**The agent spends time waiting on Seer**, Sentry's root cause analysis. Subscribe the Sentry integration to the `seer` resource, start the session on `seer.root_cause_completed`, and pass `data.root_cause` in the kickoff message. The agent then begins from a finished analysis. Two conditions apply. The delivery passes the same signature check in `src/app.ts` before anything reads it. Seer's text is also fenced as untrusted data, as `kickoff()` fences the issue title, because it derives from error data that outsiders can write.

**Webhooks are not wanted.** Use a Managed Agents scheduled deployment that runs `search_issues` each hour for new unresolved issues.

**A broken Sentry credential should be noticed early.** Register a webhook for `vault_credential.refresh_failed`, so that a person hears about a failed refresh before the next issue's session fails on it.